`networkPolicy.ingress.enabled` is the Helm value to check when the proxy of a Claude Enterprise MCP tunnel warns `connection from a non-loopback address`. On Helm, the warning means that something other than the pod's tunnel client connected to the proxy. Confirm that the value is `true` and that your cluster's network plugin enforces NetworkPolicy. Docker Compose differs: the warning appears there for each request and is expected when `peer_addr` is the address of the `tunnel-client` container.